Added complexity was the reason that the Model Context Protocol did not ask servers to keep separate templates for pre-populating the forms they show users through elicitation, its on-demand way of requesting input. A suggested value, such as the recipients of an email reply, travels inside the requested schema itself:

```typescript
recipients: {
  type: "string",
  title: "Recipients",
  default: "alice@company.com, bob@company.com"
}
```

The discarded option was called server-side templates, and SEP-1034 (created 2025-07-22, status Final) listed it among its rejected alternatives. For today's rules, the current MCP specification takes precedence over that proposal.